To quiet a noisy test suite, a developer on a spreadsheet-formula helper built on Claude added a loop: any case that fails gets two more tries, and a pass on any try counts. The pass rate rose, and the reported cost stayed flat.

That loop distorts both numbers for hill-climbing, the process in `/claude-api hillclimb` of running an eval, changing the app and measuring again. Scoring there is strict per attempt by default, so a formula that was correct only on a retry is recorded as a failure. The app's owner can decide to count such cases differently, but strict scoring applies unless they do.

Cost needs fixing as well. Retry attempts must show up in cost accounting and must not be silently absorbed, so the second and third tries belong in the totals.